**`status: "failed"` and its `content` (Claude Messages API)**

`status: "failed"` on a `tool_result` block says that the tool call has ended with an error. Two requirements apply to the block's `content`: it must be text, and it can't be empty. A result with `is_error: true` has the same requirements. Use one field or the other, because a block can't have both `status` and `is_error`.

```json
{ "type": "tool_result", "tool_use_id": "toolu_01", "status": "failed", "content": "The build stopped: missing dependency." }
```